**Question:** My core facility ran Cell Ranger ATAC and sent me the output, and a collaborator has a second dataset sitting in ArchR. How do I get each of them into Python for PeakVI?

**Answer:** Load the 10x Genomics Cell Ranger ATAC output directly with scanpy. The peak-cell matrix usually comes in `filtered_peak_bc_matrix` format, and the PeakVI reference in the scvi-tools skill of Anthropic's Bio-Research plugin reads either the h5 file or the mtx directory:

```python
import scanpy as sc

adata = sc.read_10x_h5("filtered_peak_bc_matrix.h5")

# Or from mtx format
adata = sc.read_10x_mtx("filtered_peak_bc_matrix/")
```

The ArchR dataset has to be exported from R first, and the exported files are then read in Python. The reference's example R call is `saveArchRProject(proj, outputDirectory="atac_export", load=FALSE)`. For data held in Signac, the instruction is to export the peak matrix and the metadata. PeakVI, the scvi-tools model for single-cell ATAC-seq, then works from the loaded matrix.